The signing key is what a self-hosted Claude Managed Agents server uses to sign workload authorization grants (beta), and whoever holds it can sign as any agent. A rollback can reinstate an earlier key, because the old release's files may still contain it. Those files can also bring back access that has since been removed. The operator repeats both kinds of change in the files, the key change and the access removals, before starting the old release.